**I'm new to this and not great at picking search keywords. Can I give SciSpace my research question as a plain sentence in Claude, and what will I get back?**

Yes, SciSpace for Claude accepts either a topic or a research question. Its marketplace listing calls the method question-aware semantic search. The relevant studies come back in an interactive table shown in Claude. For each study, SciSpace returns six things: the title, the authors, the year, the citation count, the abstract and a link to the original paper.